Most developers at Sofia's insurance software company work in a Linux environment on their Windows laptops. The company proxy decrypts and inspects encrypted traffic. Sofia is planning the rollout of the January desktop update and wants to know what to prepare on the Linux side.

Claude Desktop v20.24353.0 (2027-01-05) changed Code sessions in WSL, the Windows Subsystem for Linux, to use the proxy that `egressProxyUrl` or `egressProxyPacUrl` names. If Sofia's deployment sets either one, WSL Code sessions go through that proxy once the laptops have this version.

Because her proxy inspects TLS, one step comes ahead of the rollout: install the proxy's certificate in the WSL distribution on each laptop before updating Claude Desktop. The certificate instruction applies when the proxy inspects TLS.